**Q: Trying to list who's in our Claude Enterprise groups and what preferences users have set, using the Compliance API. One scope or several?**

One. Select `read:compliance_user_data` on the Enterprise Admin API key. It reads group members and organization users, and it reads user preferences, a capability that is in beta.

Be aware that the scope is wider than those records. The same key can also read members' chats, files, projects, and artifacts, plus session transcripts. All of this works only while the Compliance API is on.

If the group rosters alone would do, the Admin API offers a narrower option: `read:rbac_groups` reads groups and their members. That scope is not a Compliance API scope, so the primary owner has to select it.